`qa-email-html` is the review skill in Email Design & Copy - Automations.app, a plugin in the Claude marketplace. It examines email HTML for responsive layout, Outlook fallbacks, accessibility, broken or unsafe links, asset handling, copy consistency, the preheader and marketing footer readiness. The review is carried out without sending anything.